A newsroom's tools engineer keeps a spreadsheet recording who overrides what: whether each desk's Slack channel picks its own Claude model or takes it from above. The sheet goes stale quickly.

The Claude Tag API, in beta for Claude Enterprise organizations only, already reports this. Each channel or workspace object includes `sources` (`Sources` in C# and Go), naming the level behind every setting's value.

For all settings other than instructions, the answer depends on the kind of read:

- A read of stored values (`include_inherited` is `false`, the default) names the channel or workspace itself, or gives `null` for an unset setting.
- A read of what applies (`include_inherited` is `true`) names the level that sets the value, or gives `{"type": "default"}` when no level does.

To replace the spreadsheet, the engineer reads channels with `true` and records the source of `model`.